A finance lead asks the spreadsheet analyst to plot revenue by month, and a chart appears right in the conversation. Her developer, Olu, wants to know where it was drawn, since he plans something similar.

The chart comes from `show_chart`, the one custom, client-executed tool in the assistant-ui × Claude Managed Agents quickstart (anthropics/claude-quickstarts). Managed Agents does not run it. When the agent calls the tool, the session parks and waits. The tool's card draws an inline SVG chart from the tool's input. Then the session controller, `lib/managed-agents/session-controller.ts`, answers with a `user.custom_tool_result` event that says "Rendered to the user in the chat." That result is what lets the agent continue. Olu can see the flow by dropping in `sample_data/sales.csv` and asking, "Summarize this file, then chart revenue by month."